A security team may prefer to see Claude Enterprise security center results inside its own security tools. A change in a control's status sends an event to the organization's activity feed, and the security center's data can be read programmatically for import into those tools. That programmatic reading depends on one condition: the organization must have Compliance API enabled.